Spotting gaps in early findings, refining the next queries and cross-referencing the data are all part of an imagined research task that Anthropic assigns to a single agent. In the scenario, Claude reviews its initial results, issues a narrower web search and targeted SQL queries, and later compares tool implementation timelines with performance data. It does this analysis with the think tool, and it keeps the whole conversation in view for the final consolidated answer through extended context capabilities. The walkthrough is in the guide "Building Effective AI Agents."